**Required arguments of `anthropic_beta_claude_tag_bundle_target`**

The `anthropic_beta_claude_tag_bundle_target` resource of the Anthropic Terraform provider attaches a Bundle to a Slack target and has two required arguments, both of type String. `bundle_id` holds the Bundle's identifier, which starts with `capp_`. `type` says what kind of target is meant, and its available values are "slack_channel" and "slack_workspace". Neither argument can be updated in place, so a change to either one replaces the resource: Terraform destroys it and re-creates it.

```terraform
bundle_id = "capp_011CZkZjLP1cWxj5EtMmdgbq"
type      = "slack_channel"
```